**A `user.message` stop request (Claude Managed Agents, beta)**

A stop request sent as a `user.message` targets only part of the primary thread's work in a session with async tools. On reading it, the agent can list the thread's open scripts and end one of them. The server then closes the open calls that belonged to that script. This is a request, and the agent might not carry it out. If the script has to end, send a `user.interrupt` event instead.